**Q: What's the `[2:]` for in the Python Streamlit app from Anthropic's customer support guide? Can I delete it?**

Leave it in, or customers will see your setup prompt. The app seeds the conversation sent to Claude with two messages: a user turn containing `TASK_SPECIFIC_INSTRUCTIONS` (prompt text imported from `config`) and an assistant turn saying `"Understood"`. The seeding happens only when `"messages"` isn't yet in session state. Slicing with `[2:]` makes the display loop skip that pair, while both messages stay in the history.

```python
if "messages" not in st.session_state:
    st.session_state.messages = [
        {"role": "user", "content": TASK_SPECIFIC_INSTRUCTIONS},
        {"role": "assistant", "content": "Understood"},
    ]

for message in st.session_state.messages[2:]:
    if isinstance(message["content"], str):
        with st.chat_message(message["role"]):
            st.markdown(message["content"])
```